**Q: I set up CMEK in the Claude Console before. Now I need it for Claude Enterprise. What are the exact steps there?**

For Claude Enterprise you add the customer-managed encryption key (CMEK) in claude.ai, as an Owner or Primary Owner:

1. Under **Organization settings**, open **Data and privacy** and find **Encryption keys**.
2. Click **Add key**, fill in a **Display name**, and select **AWS KMS**.
3. Tick the checkbox confirming you've read the CMEK documentation and click **Continue**.
4. Make sure your key policy includes the **Organization ID for the key policy** shown, paste the ARN into **KMS key ARN**, and click **Add**.

This is irreversible and organization-wide. The key can't be removed or replaced, Anthropic can't recover the data if it's deleted, and some features turn off or change for all users.